**Q: What's actually in ONCALL.md in the oncall-kit webshop example, and when does it get written?**

In the fictional run1-webshop example from anthropics/oncall-kit, ONCALL.md is the standing on-call policy. It was filled in at the Interview gate, the setup phase in which paging thresholds get set, on 2026-06-02, and it has been amended by pull request since then, for example with the weather opt-in on 2026-07-06. Its sections cover scope, incident records, the incident lifecycle, paging policy, severity norms, deploy windows, the routing tree, alert-rule proposals, a read-only guarantee, status on demand together with the weather report, and handoff and sitreps.